**I assumed that stopping a self-hosted Managed Agents worker mid-session loses memory edits however I stop it. Is cancelling really any different from killing?**

The two outcomes differ. Consider `EnvironmentWorker`, the SDK worker that runs tools and syncs attached memory stores for a self-hosted Claude Managed Agents session. If you cancel it partway through a session, it skips the final memory sync, yet it still uploads the files that changed and removes the store directories under `/mnt/memory/`. If you kill the process, no teardown happens at all: the closing upload never runs and the directories stay on disk. In Python, cancelling means cancelling the task that runs `run()` or `handle_item()`. TypeScript aborts the worker's `signal`, and Go cancels the context.